**`organization_not_eligible` compared with missing approval**

`organization_not_eligible`, found in `error.details.error_code` after a failed External Storage registration, means that customer-owned storage isn't available to the organization. A separate failure exists in the Enterprise Frontier Safeguards beta: an organization may be able to make these Admin API requests while Anthropic hasn't approved it to use customer-owned storage. In that case, the response directs you to your Anthropic account team.